**First week with the Claude API, and this came back. Where do I start looking?**

```json
{
  "type": "error",
  "error": {
    "type": "not_found_error",
    "message": "The requested resource could not be found."
  },
  "request_id": "req_011CSHoEeqs5C35K2UUqR7Fy"
}
```

Start with the URL. The `not_found_error` type goes with HTTP 404, which the Claude API returns when it can't find the resource you requested. Two parts of the request URL deserve a look: the endpoint path, and any resource IDs included in it. Log the full URL that your code actually sent, then compare each piece with what you intended. The `request_id` field in the response identifies the request for tracking and debugging.